**The two jobs an application gives its MCP client**

An application that connects Claude to a Model Context Protocol (MCP) server has two main things to do with that server. First, it must find out which tools are available and pass that list to Claude. The MCP client sends a ListToolsRequest for this. Second, it must run a tool whenever Claude asks for one, which the client does with a CallToolRequest. A custom Python MCP client class offers the first job as the method `list_tools()` and the second as `call_tool()`.